On his first morning at an agency, Kofi inherits several client accounts. One network seems to have dropped off, and when his manager says "post the launch for the coffee client," he needs the request to land on the right brand.

In the Metricool Social Media Management plugin for Claude, the `metricool-get-started` skill handles this setup stage. Its purpose is to set up Metricool and get the user to a first result. It checks the connection, shows which brands and networks are connected, and connects or reconnects a network, which covers Kofi's dropped account. It also resolves which brand a request means, and it schedules a first post. Like the plugin's other skills, it works through the Metricool connector and the user's Metricool sign-in.